One handler can serve Slack, Teams, Discord, Telegram, or WhatsApp when the adapter of Vercel's Chat SDK is swapped. The browser chat app that shows this gives each conversation a persistent Claude Managed Agents session. Its agent, a research analyst, uses web search, streams a brief token by token, and has its tool calls displayed in a live feed. Claude Quickstarts (anthropics/claude-quickstarts on GitHub) lists the app as Managed Agents: Chat SDK.